**I'm the Owner of our Team plan, and people are asking for Claude to check its analyses automatically in Claude Science. How do I allow that, and will it cost us?**

The feature is auto-review, and on Team and Enterprise plans it's off by default for the organization. As an Owner, go to **Organization settings > Claude Science** (claude.ai/admin-settings/claude-science) and turn on **Auto-review for Claude Science sessions**. This allows the feature, and each member can then turn on auto-review for themselves.

It can cost more: auto-review draws down usage faster for members who turn it on, and it can increase your organization's spend. Enterprise organizations that use custom roles also need to enable it per role, and auto-review isn't available to every Enterprise organization yet.